Who pays for the Claude usage that happens inside a developer's product? The customer can, through the Claude organization that the customer already has. Anthropic calls this feature Linked billing and powers it with Claude Platform OAuth. That service is a prerelease beta that might not be fit for production use, and its endpoints, parameters, and behavior can change before the beta ends.